Hannah manages infrastructure for a research lab. She tries to remove an outside key entry from the lab's Claude API organization, and the request comes back with HTTP status 400 and this code:

```
error_code: "external_key_in_workspace_policy"
```

The Claude API External Keys endpoints use `external_key_in_workspace_policy` to say that the External Key can't be deleted or reconfigured while the organization's Workspace Policy lists it as an allowed key. The block therefore covers more than her `DELETE /v1/organizations/external_keys/{external_key_id}` call; reconfiguring the same key is not possible either. The condition holds for as long as the key appears among the allowed keys in the Workspace Policy, so that policy is where Hannah looks to see why the key is held in place.